**Handover memo: why our tutoring chat pauses at compaction**

You are inheriting a Python tutoring chat on `claude-opus-5-6`. It relies on threshold compaction, a beta of the Claude Messages API (`betas=["compact-2026-01-12"]`) that summarizes older context into a `compaction` block when the input grows past a trigger.

There were two designs to pick from. One carries on from the summary and nothing else. The other pauses after compaction and reinserts recent turns verbatim behind the block. Students often write "redo that last step", so we wanted the previous exchange in its exact wording and chose the second. This entry in `context_management["edits"]` sets it up:

```python
{
    "type": "compact_20260112",
    "trigger": {"type": "input_tokens", "value": 100000},
    "pause_after_compaction": True,
}
```

After a summary is written, the history shrinks to an `assistant` message whose only content is the `compaction` block, plus `messages[-3:]`: the earlier user message, Claude's answer to it, and the current user message.

Leave the thinking filter in place. The kept assistant turn loses its `thinking` and `redacted_thinking` blocks because Claude produced them while the full history was present. On models with preserved thinking they fail the prefix check after a summary replaces that history, and the request can end in a 400 error.

Should you add async tools, trimming needs two guards first. Check whether a call was still running at the block, meaning its latest `tool_result` before the block has `status: "running"`. Check also whether a kept message has a `tool_result` for a call older than the three kept messages. If either holds, keep the original list, append the response and continue the request.